The help center of a bike-repair booking service needs an article titled "How do I detach my Claude account?" The writer asks the developer where cyclists should click, expecting a new screen to be built first.

None is required. For apps that use Sign in with Claude (beta), users can remove the link themselves on claude.ai. The article can give these steps:

1. On claude.ai, open **Settings > Account**.
2. Find the section **External apps you signed in to with Claude**.
3. Unlink the booking app there.

The article should warn that an unlink can't be undone: linking again means signing in and approving offline access, which makes a new connection. The developer should also know that unlinking doesn't block the cyclist from signing in later, and that Anthropic won't notify the service. Its next token refresh for that cyclist returns `invalid_grant`.